**For a test, I want to assert that my seeded prompt reached the Claude Managed Agents session. Which field of the create response do I check?**

None of them, because the create response doesn't echo `initial_events`, the events you seed at session creation. In Claude Managed Agents (beta), you read them back from the session's event list. This Python loop picks out `user.message` events and prints their text blocks:

```python
for event in client.beta.sessions.events.list(seeded_session.id):
    if event.type == "user.message":
        for block in event.content:
            if block.type == "text":
                print(f"Seeded event: {block.text}")
```

Here `seeded_session` is the object returned by `client.beta.sessions.create`. Seeded events are persisted before the create response returns, so your test can compare `block.text` with the prompt it sent.